Direct LinkedIn contact with technical leads was one way that customers of an IDE maker asked for Claude to be integrated into the company's AI assistant. Such active requests validated the firm's choice of Claude, according to Anthropic's customer case study. The company was JetBrains, and the account came from its AI Director, Vladislav Tankov.